**List Review Notices and Get Review Notice**

List Review Notices is a beta endpoint of the Claude API that lists Anthropic's notices to the organizations that the API key can reach, newest first by default. One condition limits the results: a notice is returned only if the API key can read every case in that notice's `case_ids`. Get Review Notice reads a single notice by its `{notice_id}`.

```text
List Review Notices  GET /v1/compliance/review/notices
Get Review Notice    GET /v1/compliance/review/notices/{notice_id}
```